Priya maintains the public API for a small logistics company, and her week mixes three kinds of work: writing reference pages, checking the API description for mistakes, and looking up how her documentation tool handles some setting. She already uses Redocly and would like Claude to help with all three.

The Redocly plugin, listed in the Claude marketplace on claude.com, is made for this work. Its description reads "Write, lint and document APIs with Redocly." It provides skills for Redocly CLI, for lint rules and for Redocly docs projects, which match her writing and checking tasks. For her lookups, it offers live search across the Redocly documentation through the Redocly MCP server. Priya gets it from the plugin's page at https://claude.com/marketplace/plugins/redocly, where the "Add to Claude" link opens in a new tab.